# Forum answer: "My `sk-ant-api03-` key gets a 404 from the activities list"

> I call `GET /v1/compliance/activities` with the key I use for development and get 404 `Not found`. It's a list endpoint with no ID in the path. What is missing?

The problem is almost certainly the credential. A key beginning `sk-ant-api03-` is a Developer API key, and Anthropic's Compliance API does not accept that type. It treats your request as if no key had been sent and answers with status 404, type `not_found_error` and the bare message `Not found`.

That response is misleading because a mistyped path produces exactly the same status, type and message. It doesn't depend on the endpoint or on a resource ID, which is why a list call can return it.

Key-based calls work with two key types, both sent in the `x-api-key` header:

- a Compliance Access Key, prefix `sk-ant-api01-`
- a Console Admin API key, prefix `sk-ant-admin01-`

```bash
curl -i "$API_BASE/v1/compliance/activities" -H "x-api-key: $COMPLIANCE_KEY"
```

Here `$API_BASE` is your API host, and `$COMPLIANCE_KEY` must start with one of those two prefixes.

After you switch keys, read the next status this way. A 401 Unauthorized means the key is of an accepted type but failed to authenticate, and that holds on every endpoint. A bare `Not found` on one path while your other calls succeed points to the path, so compare it with the Compliance API reference.

Two endpoints would have given you a different answer. `GET /v1/compliance/organizations/{organization_id}/settings` and `GET /v1/compliance/organizations/{organization_id}/security_posture` reply to a missing or wrong-type key with 401 `authentication_error` rather than 404.